**Q: I want different guardrails on AI coding agents depending on a developer's team or role. How do I link Claude Code activity to actual people?**

Endor Labs AI Governance makes that link. It uses the Claude Compliance API, which exposes Claude data to security platforms, to pull Claude Enterprise users, roles, and groups. With that information it attributes Claude Code activity to real developer identities. Security teams can then apply role- and group-aware guardrails across their AI coding agents. To set it up, your Claude Enterprise organization's Primary Owner enables the Compliance API. If your organization is linked to a parent organization, the parent's Primary Owner enables it, and the setting applies to every linked organization. Create an access key and follow the Endor Labs setup guide.